**Q: The `workspace_id` I see in Claude Tag objects starts with a `T`. That's Slack's ID rather than one Anthropic's API assigned, right?**

Right. In the beta Claude Tag API, `BetaClaudeTagSlackWorkspaceIdentifiers` holds the identifier Slack shows for a workspace, which is Slack's own and not an identifier of the API. Its `workspace_id` field is a string starting with `T`, such as `T0123ABCD`:

```json
{
  "workspace_id": "T0123ABCD"
}
```

Channels have a counterpart object, `BetaClaudeTagSlackChannelIdentifiers`. It holds the identifiers Slack shows for a channel, and those too belong to Slack and are not identifiers of the Claude Tag API.